**Claude Design: a short timeline**

**The first week.** Anthropic reported that over one million people used Claude Design, its product for creating designs with Claude, in the first week. The company said that user feedback is shaping what it builds next.

**The "on brand" announcement.** Anthropic later published "Claude Design now stays on brand for daily work." The article said that Claude Design now keeps to a user's design system from one project to the next, works fluidly with Claude Code, lets people edit directly on the canvas, and connects to more of the tools they already use. It also placed Claude Design in the sidebar of the Claude desktop app. Anthropic described its goal as unchanged: to let users explore more directions than a deadline usually allows, and to make the handoff to polish or build as easy as possible.

**September 2026.** An update added to that article said that Claude Design now works inside any conversation with Claude, including Claude Code and the Artifacts tab. This is in beta on paid plans. The update also noted that slide decks have their own starting point, called Claude Slides.

**Where a project can begin.** The article's getting-started guidance lists three routes into Claude Design:

1. Ask for a design in any conversation with Claude, Claude Code included.
2. Start one from the Artifacts tab.
3. Keep using claude.ai/design.

For people without an idea to begin with, Anthropic suggests asking for three directions on their next landing page and picking the one worth refining.